# How to Start a New Commerce Agent with commerce-builder

These steps use commerce-builder, the Claude Code plugin in the anthropics/commerce-agents repository, to build a shopping agent (for a business's customers) or a merchant agent (for its staff) from scratch.

**Install the plugin.** Add the marketplace, then install from it:

```bash
claude plugin marketplace add anthropics/commerce-agents
claude plugin install commerce-builder@claude-commerce-agents
```

The path of a local clone can replace `anthropics/commerce-agents` in the first line.

**Scaffold the agent.** Run `/scaffold-commerce-agent`. It interviews you about your stack, plays the plan back to you, and then scaffolds a shopping agent, a merchant agent, or both on the reference packages. What it learns goes into your project's `CLAUDE.md` under this heading:

```markdown
## Commerce agent decision record
```

**Wire the backend.** The scaffold leaves backend methods stubbed, and filling them in is your job.

**Add flows.** Run `/add-commerce-flow` once for each flow in your v1 index. It reads the decision record instead of asking you again.

**Write evals.** Run `/author-commerce-evals`, which reads the same record. Re-record after every change to a prompt, a skill or the runtime.

**Deploy.** Follow `docs/deployment.md` in the repository. Authentication is wired by your deployment, and so are the memory controls that a deployment owes its users; the repository's `docs/safety.md` lists them.

If you already run an agent, the first step after installation differs: use `/review-commerce-agent` and the rows it converts in place of the scaffold and the stubbed methods.